**Q: After I paste my exported memories into Claude, does it just keep that whole block of text as one note? I'd like to check what it saved. We're a Team org on the legacy memory setup.**

It breaks the text down. In Claude's legacy memory experience (the one showing **Memory** in **Settings > Capabilities**, or **Generate memory from chat history** in the updated layout), clicking "Add to memory" makes Claude extract key information from the pasted text and store it as individual memory edits. Click "Manage edits" to review them.

The review is useful because imports are experimental and Claude may not always incorporate them successfully. Claude's memory also focuses on work-related topics, so personal details unrelated to work may not be retained.